**Q: I heard you can halt Claude partway through a task in a Slack channel thread with Slack's own Stop button. Is that real?**

It is. The Claude Code 2.1.280 changelog lists this under Claude Tag, which covers Claude's work in Slack. The release added three of Slack's native features to Claude's threads in channels: the Working indicator, the Stop button and the thread title. The Working indicator stays up until Claude finishes, so it tells people in the thread that the task is still under way. Pressing Stop interrupts the task.